**`headersHelper` runs on every connection attempt**

`headersHelper` is a command configured for a Model Context Protocol (MCP) server in Claude Code that can supply the server's `Authorization` header. Claude Code runs it again each time it attempts a connection. A retry therefore carries a fresh credential and can succeed after a transient rejection, such as a token-rotation race. Once you've repaired the helper or the place it gets its credential from, open `/mcp`, select the server, and choose **Reconnect**.